Halfway through a migration task, a user may need the exact function that Claude has written, character for character, before the agent finishes. A status line can't be relied on for that, because the text of a progress update (Claude's short note between tool calls, shown through a beta display setting on the Messages API) is a summary. For verbatim content in the middle of a task, Claude Platform's recommended approach is a custom tool whose job is to send a message.